An on-call engineer at a ticketing company wants to log what the server sent back with each Claude call, including streamed replies and failed requests. Her Ruby background jobs also get interrupted mid-request during deploys. The service runs version 1.9.0 of the library.

The Anthropic Ruby SDK (anthropic-sdk-ruby) improved both areas in autumn 2025. Version 1.10.0 (2025-09-29) exposed response headers for both streams and errors. Version 1.13.0 (2025-10-29) added `headers` and `status` methods to `MessageStream`, and it added handling of thread interrupts in the core HTTP client.

On 1.13.0 or later, she can call `headers` and `status` on a `MessageStream` for her logs. Stopping at 1.10.0 would expose the headers but leave out those two methods and the interrupt handling.